# Recipe: a Python helper for the EFS project link on Amazon Bedrock

Platforms that offer Enterprise Frontier Safeguards (EFS) through Amazon Bedrock connect each end customer's Bedrock project to a user profile, the record that identifies that customer to Anthropic. The Anthropic SDK has no method for the linking endpoint, so a small wrapper around `client.post` does the job.

**Input from AWS.** The link needs a token issued for this particular project:

```bash
aws bedrock start-trusted-access-program-project-application \
  --program-identifier anthropic-efs \
  --project-identifier "$PROJECT_ID" \
  --region us-east-1
```

Put the response's `applicationToken` in the `APPLICATION_TOKEN` environment variable. It is good for about an hour, so run the helper soon afterward.

**The helper.**

```python
import os
import anthropic

client = anthropic.Anthropic()

def link_project(profile_id, project_arn):
    return client.post(
        f"/v1/user_profiles/{profile_id}/providers/aws/bedrock_workspaces",
        cast_to=object,
        body={
            "workspace_arn": project_arn,
            "application_token": os.environ["APPLICATION_TOKEN"],
        },
        options={
            "headers": {"anthropic-beta": "user-profiles-bedrock-workspaces-2026-10-21"},
        },
    )

print(link_project(
    "uprof_011CZkZCu8hGbp5mYRQgUmz9",
    "arn:aws:bedrock:us-east-1:123456789012:project/proj_abc123def456",
))
```

**Notes for callers.**

- Run it with a credential that belongs to an Organization Admin.
- The profile ID is part of the URL path, while the body holds the ARN and the token.
- Pass `project_arn` through untouched. `workspace_arn` must match the ARN exactly as AWS returned it when the project was created.
- Field names change between the two systems: AWS responds with `applicationToken`, and Anthropic's endpoint takes `application_token`.
- The beta header here is not `platform-efs-attestation-2026-11-05`, which is the value for creating the EFS user profile.
- Success returns an ID beginning with `bewo_`.